Priya, a backend developer at a logistics firm, wants to run Claude Code against her team's Google Cloud project, and she has a demo at the end of the week. Before Claude Code can use a model on Google Cloud's Agent Platform (formerly Vertex AI), she needs access to that Claude model.

The request goes through the Agent Platform Model Garden:

1. Open https://console.cloud.google.com/vertex-ai/model-garden.
2. Search for "Claude".
3. Request access to each model she plans to use, for example Claude Sonnet 4.6.
4. Wait for approval.

Approval may take 24 to 48 hours, so Priya files the request on Monday rather than the night before her demo.